**Publishing to the MCP Registry with no package at all**

No Node.js installation, no npm account, no `mcpName` property in `package.json` and no npm publish are needed when a Model Context Protocol (MCP) server is offered solely through a remote endpoint. The work starts directly at installing the `mcp-publisher` CLI tool. The endpoint's URL has to be reachable by the public for this route to apply. The MCP Registry (in preview) calls such a server a remote-only server and accepts its metadata alone.